**Tracking slash commands and effort levels in Claude Code telemetry**

A team that wants to see which slash commands people run, or to break down cost by effort level, gained the needed OpenTelemetry fields on April 22, 2026, in Claude Code 2.1.117. For models that support effort levels, `api_request`, `api_error`, `token.usage` and `cost.usage` began carrying an attribute called `effort`. Slash commands became identifiable on `user_prompt` events through `command_name` and `command_source`. One exception applied: custom and MCP command names appeared redacted without `OTEL_LOG_TOOL_DETAILS=1`.